**Q: How do I debug "Unexpected error while invoking tool" on my Claude connector?**

Compare the failing call inside and outside Claude. The message means Claude's tool call reached your MCP server and the server returned an error result.

1. Run the same tool call against your server in MCP Inspector (https://modelcontextprotocol.io/docs/tools/inspector), and compare what comes back with the error Claude reports.
2. Look in your server's logs for the tool handler's error at the time of the failure, and determine whether every user of the connector is affected or just one account.

If neither step reveals the cause, report the problem to Anthropic with the tool name and the time of the failure. This error has no `ofid_` reference ID to include.